**A healthy-looking bucket with some objects missing**

A customer-owned storage bucket on the Claude API can pass Anthropic's daily check, keep the same `status.healthy` value, and produce no `external_storage.failed` or `external_storage.recovered` organization webhook (beta), even though part of its access is broken. Looking in the bucket yourself for the expected objects is how you cover this gap. It applies when the failure is limited to the IAM roles for Transcripts and Safety Cases.